`ZOOM_APP_BASE_URL` is an optional `.env` key in the Zoom Apps SDK environment variables reference, one of the files of the partner-built Zoom plugin in Anthropic's knowledge-work-plugins repository. It serves as an internal base URL alias for a Zoom App. The reference does not point to a Zoom Marketplace page for this value; its instruction is "Set to your deployed app origin".